Claude Mythos 5.1 mirrors Claude Fable 5.1 in capabilities, limits, per-token pricing and API behavior, and only verified organizations can call it, using `claude-mythos-5-1`. One difference exists. The history-editing check, which concerns edits to earlier conversation turns, is enforced by default for Claude Mythos 5.1 on the Claude API, Vertex and Foundry. New projects should pick `claude-mythos-5-2` if the organization has access to it, and `claude-fable-5-2` if it does not.